**Packaging a question for Claude on Amazon Bedrock**

Asking Claude "What's 1+1?" through Amazon Bedrock takes a little wrapping. In Python with boto3, the question becomes the value of a `text` key, that item is placed in a `content` list, and the list sits next to a `role` of `"user"`:

```python
user_message = {"role": "user", "content": [{"text": "What's 1+1?"}]}
```

This role-plus-content-list structure is called a user message, and it is what you put in the `messages` list when calling the `converse` method.